**Renewal pods are still listed after I removed a Claude Enterprise MCP tunnel install from our Argo CD cluster. Did the cleanup fail?**

Those are the one allowed leftover. After deleting the install's Secrets, check the namespace:

```bash
kubectl -n mcp-tunnel get pods,secrets
```

Nothing from the removed install should appear, apart from any renewal pods that stay on Argo CD. Use the install's own cluster context, and its own name if it isn't `mcp-tunnel`.

If some other object stays on Argo CD, remove its `argocd.argoproj.io/hook-finalizer` finalizer, for example with `kubectl edit`. A failed setup Job or its pods are a separate case, handled by deleting the Job and its objects.